**Custom MCP servers in Claude Tag: hosting requirement**

A custom MCP server gives Claude tools that aren't in Claude Tag's connector list, and it must be a remote endpoint that Claude can reach at a URL over the internet. Claude Tag sessions run in a cloud sandbox that Anthropic hosts, not on anyone's machine. A server that runs locally over stdio therefore can't be connected, and packaging it as a desktop extension doesn't change that. Host such a server as a remote endpoint first, then connect it.